**When an SSH clone of a marketplace can't ask questions**

A teammate may clone a private repository by hand after typing a key passphrase, yet be unable to add the same repository over SSH as a Claude Code plugin marketplace. Claude Code's `git` calls are non-interactive, so a passphrase can't be entered and an unknown host can't be confirmed. The teammate needs the host recorded in `known_hosts` ahead of time, plus a key usable with no prompt. Loading the key into `ssh-agent` is one way to get that.